**Why is `content` null after I create a memory?**

*My POST to the Claude API memory store returned 200, but the response shows `content: null`. Did my text get dropped?*

No, that is the default response shape. The Claude API's beta memory endpoints take an optional `view` query parameter that decides whether a `memory` or `memory_version` in the response includes its `content`. With `"basic"`, `content` is set to `null`, and with `"full"` it is populated. The default is `full` on retrieve operations and `basic` on list, create and update operations, so Create a Memory leaves the text out unless you ask for it:

```
POST /v1/memory_stores/{memory_store_id}/memories?view=full
```

Even under `basic`, `content_size_bytes` and `content_sha256` are filled in, so you can use them to check what was stored.